**Comparison: HumanLayer, Ambral and Vulcan Technologies**

"How three YC startups built their companies with Claude Code," which Anthropic published on November 17, 2025, covered three companies from different Y Combinator (YC) batches. All three used Claude Code, Anthropic's agentic coding tool, but in different markets.

| Company | YC batch | Field |
|---|---|---|
| HumanLayer | F24 | Tooling for AI agents and engineering teams |
| Ambral | W25 | AI-powered account management |
| Vulcan Technologies | S25 | Regulatory complexity |

HumanLayer serves engineering teams with a product called CodeLayer, which helps them run multiple Claude agent sessions in parallel by means of worktrees and remote cloud workers. At publication, the company had closed several large pilots since the start of Q4 2025, with engineering teams of all sizes.

Ambral's concern is customer relationships. Its system synthesizes signals from customer activity and interactions into an AI-powered model of each account, then pinpoints which customers need attention and for what reason. It either drives expansions autonomously or recommends them, and it watches for early signs of dissatisfaction in order to prevent churn, the loss of customers. CTO Jack Stettner, then the sole engineer, used two Anthropic tools in separate roles: Claude Code for development, and the Claude Agent SDK to power the product itself.

Vulcan Technologies was reported to be applying Claude Code to regulatory complexity, for both the government and industry.